When a user asks Claude about Microsoft Ads performance, such as live metrics for a campaign, ad group, keyword or ad, the Windsor.ai for Search Ads plugin has a skill meant for it: `microsoft-ads`. Questions about Google Ads performance, such as cost, impressions and clicks by campaign, ad group or keyword, belong to its counterpart, `google-ads`. Both skills analyze and manage their platform through Windsor.ai.